Five values are available for saying which kind of event a rule applies to: `bash`, `file`, `stop`, `prompt` and `all`. One example rule picks `stop` so that it can ask about tests before Claude finishes:

```markdown
---
name: require-tests
enabled: true
event: stop
pattern: .*
---
```

The chosen value goes in the `event` field, which sits in the frontmatter of a rule file for the hookify plugin.